Inside a coworking-space management product, each venue is an "organization" and some staff carry an `admin` flag. A developer adding the option for venues to pay for their own Claude usage assumes that Anthropic's words mean the same things.

They don't. In Claude Platform OAuth (beta), a Claude organization is an organization account with Anthropic. The software company has one, and so does each venue that links its organization for billing, which puts two Claude organizations in every billing link: yours and the customer's.

An administrator, in Claude Platform OAuth, is a member of a Claude organization who holds the Admin role or the Billing role. The product's own `admin` flag plays no part in that definition, and a member with the Billing role counts as an administrator just as one with the Admin role does. These meanings apply only to Claude Platform OAuth.